**Accessing Smartsheet dashboards from Claude**

When a conversation with Claude turns to Smartsheet dashboards, two tools cover the access, one for listing dashboards and one for getting a single dashboard:

```
list_dashboards
get_dashboard
```

This pair is provided by the Smartsheet connector, an integration in the Claude marketplace on claude.com that lets users analyze and manage their Smartsheet data by talking with Claude.